Wei built the service that returns each employee's Claude Desktop configuration, known as a bootstrap server. Users log in to Microsoft Entra without trouble and the token looks valid, yet his server's log fills with `unexpected "iss"` and sometimes `unexpected "aud"`. He has been tempted to loosen token validation.

The probable cause lies in the Entra app registration, whose accepted-token-version is still at its default. Two fixes are available. Wei can open the registration's Manifest and set the accepted token version to `2`. Alternatively, he can change the server to accept both token forms: the v1 form, which uses `sts.windows.net` and `api://CLIENT_ID`, and the v2 form. Either route lets the issuer and audience checks stay in place while Claude Desktop's tokens pass them.